`read:analytics` is the Enterprise Admin API key scope for the analytics APIs, and it covers two of them. Through the Claude Enterprise Analytics API, it reads engagement, adoption, cost and usage reports. Through the Usage and Cost Analytics API, it reads token usage and cost reports.